A Claude Code plugin author who wants starter trigger text for an agent that writes tests, writes docs or validates code can copy a ready-made pair. The first half is a frontmatter `description:` that begins "Use this agent when you need to...", names "Typical triggers" and ends with a pointer to the agent body. The second half is a body section of prose bullets, like this one for validation:

```markdown
## When to invoke

- **Pre-commit validation.** The user signals readiness to commit. Run validation first and surface any issues.
- **Explicit validation request.** The user asks for the code to be validated.
```

These pairs form the template library of `triggering-examples.md`, part of the agent-development skill in plugin-dev, in anthropics/claude-plugins-official.